**Sonnet 5 versus Sonnet 5.5 for mid-session system context**

Within the Sonnet line, the cutoff for appending system-level context to a Claude Managed Agents (beta) session falls at version 5.5: Claude Sonnet 5.5 and later can receive it, and Claude Sonnet 5 cannot. Other models that can receive it are Claude Haiku 5.5, Claude Opus 4.8 and later, Claude Mythos 5, Claude Mythos 5.1, Claude Mythos 5.2, Claude Fable 5, Claude Fable 5.1 and Claude Fable 5.2. Only the agent's primary model is compared with this list. The event governed by it is `system.message`.